**How do I tell Claude "answer more briefly from now on" ten turns in, without breaking its earlier thinking?**

Leave `system` as it is and append the instruction as a system message, meaning an entry in `messages` with `role: "system"`. Put it at the end and keep it there on later requests.

On models with preserved thinking, such as Claude Fable 5.1 or Claude Sonnet 5.6, the prefix check fails if `system` changed after Claude produced a thinking block you send back. An appended message changes nothing that precedes the existing blocks, so they remain valid.

This approach is meant for your own instructions. Text that other people can edit is an exception and is handled differently.